**curl newbie. I have leaf index 41 from an Access Transparency event. How do I get it into the request without hand-building the URL?**

Combine `-G` with `--data-urlencode`, which sends the value as a query parameter on a GET request. For the inclusion endpoint of Anthropic's transparency log, a beta part of the Compliance API, the command is:

```bash
curl --fail-with-body -sS -G \
  "https://api.anthropic.com/v1/compliance/transparency_log/inclusion" \
  --data-urlencode "leaf_index=41" \
  -H "x-api-key: $ANTHROPIC_COMPLIANCE_ACCESS_KEY" \
  -H "anthropic-version: 2026-10-21"
```

Swap `41` for the `transparency_log_leaf_index` on whichever event you want to prove. The key in `x-api-key` is the same key, with the same scope, that you use to read the Activity Feed. The reply is a JSON proof containing the audit path hashes and the latest signed checkpoint.